In a smart-home app, Claude can control lights, locks, sprinklers, speakers and many more device types. The developer rebuilds the function list on each turn, guessing from keywords which devices matter, and almost nothing is ever read from cache.

Modifying tool definitions invalidates the entire prompt cache on the Claude API: tools, system and messages. The tool search tool gives on-demand loading without that penalty. Tools marked with `defer_loading` stay out of the system-prompt prefix. When Claude discovers one through tool search, its definition is appended inline to the conversation history as a `tool_reference` block, and the cached prefix is untouched.

For this app, a few everyday tools stay always loaded, with `cache_control: {"type": "ephemeral"}` on the last of them. The sprinkler and speaker tools are deferred and found when a resident asks. The same cache hit then holds across every turn.